# Retrospective: two false alarms during an MCP tunnel test

A platform team deployed a Claude Enterprise MCP tunnel with Docker Compose, and an Owner added their MCP server as a custom connector. Ilse, the engineer, watched the log of `mcp-proxy`, the stack's proxy. Kwame, an organization member, ran the test in claude.ai.

**First alarm.** Before Kwame had signed in, Ilse saw a `request completed` line for the connector with `status` `401` and reported a fault. There was none. A `401` ahead of sign-in is expected. Kwame opened his connector settings, clicked **Connect**, signed in, and asked Claude to use one of the connector's tools.

**Second alarm.** Ilse was pulled into a call and returned ten minutes later to run:

```bash
docker compose logs --since 2m mcp-proxy | grep "request completed"
```

Nothing for the tool call appeared. A missing line normally counts as a failed test, but this reading was invalid. The command looks back only two minutes and has to run within that time after the call. Kwame asked Claude to use the tool again, Ilse ran the command immediately, and the line showed `200`.

**What would have been a real failure.** With the command run in time, two results mean the test failed:

- The log has no `request completed` line for the tool call.
- The call's line has a `status` other than `200` or `202`, the pre-sign-in `401` aside.

In both cases the next job is to find where the request failed.

**Change adopted.** The member now messages the engineer after signing in and again on sending the tool request, so that each log line can be placed before or after sign-in and read inside the window.